Enablement became an investment priority at the cybersecurity company Cyera after employees had access to Claude, on the reasoning that "Learning these tools requires time in them." Alongside that, the company was turning to the most strategic projects it could take on and to leveling up its teams. Both points came from Cyera VP of AI Steve Klementowski, quoted in Anthropic's customer case study of Cyera.